A finance manager at a logistics firm learns that the security team wants software from an outside vendor that runs on Claude. She asks whether it can be paid for through the company's existing relationship with Anthropic.

The "Agents and products" page on Claude Marketplace lists Claude-powered software products from Anthropic's partners, and there are two ways to pay. The first is a Claude Marketplace purchase, in which an eligible organization puts a portion of its Anthropic commitment, which is budget it has already approved, toward an eligible product. This route is in limited preview. The second is linked billing, in beta, in which Anthropic bills the customer's Claude Platform organization directly for the Claude usage inside a product that supports it. She can select "Request to buy" or contact the account team about the first route, and she would set up the second inside the partner's product.